**Why Claude keeps working in the Chrome side panel without stopping**

A user running a browser task in the side panel may notice that Claude carries on continuously and stops only for actions that require their approval. This behavior comes from a mode called "Automatically approve," which the Cowork side panel of Claude in Chrome starts in by default. That panel is a Claude Cowork session, found on Pro, Max, Ultra, and Team plans and on Enterprise plans once an admin enables it.